A team lead at an accounting software firm doubts a redesign. She asks whether an assistant can be trusted to repeat a random-looking string correctly, call after call, when the server used to remember everything silently.

SEP-2567 (created 2026-03-11, status Final), the Model Context Protocol (MCP) proposal that replaces sessions with explicit handles, addresses this objection. It argues, without naming particular model versions, that the models current when it was written routinely and reliably carry opaque identifiers through conversations: file paths, URLs, commit hashes, PR numbers, and UUIDs returned from prior tool calls. It treats compaction, where a long conversation is summarized, as the harder case, but one that affects any long-horizon state. If the compactor drops live tool-call results, the model also loses track of what is in a session-scoped cart. Her team's effort belongs in making the client keep handles across compaction.